**All `action` values for attestation events**

*List of possible `action` values on `org_security_control_attestation_updated` in the Compliance API Activity Feed?*

Five values are documented for this activity, which records attestation changes on the Security posture page:

| `action` | What happened |
| --- | --- |
| `attested` | A control with no attestation received one. |
| `changed` | The attestation was saved again with a different value. |
| `renewed` | The attestation was saved again with the same value. |
| `cleared` | A person cleared the attestation. |
| `lapsed` | The attestation ended automatically, with no person ending it. |

One dated exception applies: on or before October 23, 2026 (UTC), `changed` can also record a same-value save. If you meet an `action` outside this list, pass it through.